**Hit Esc to stop Claude Code mid-turn and a little popup said "stopped · type a message to continue". Did I break one of my mods?**

No, and there's nothing to fix. The `stopped · type a message to continue` toast appears when, after you stop a turn (Esc is one way), a mod tries to begin work by itself and Claude Code prevents it.

Once you send your next message, mods are allowed to start work again, and some of that work resumes without you doing anything. Not all of it is guaranteed to return, though. If the thing you were expecting from the mod doesn't reappear, ask for it again or run the mod's command a second time.